Having Claude Code installed is the one requirement listed for using `/new-sdk-app`, `agent-sdk-verifier-py` and `agent-sdk-verifier-ts`. The README that documents them says they become available automatically at that point, and it states that the plugin containing them is included in the Claude Code repository. That plugin is Anthropic's Agent SDK Development Plugin for Claude Agent SDK applications.